**Connect for your team** and **Make available to org members** are the options an Owner on a Claude Team or Enterprise plan selects to add a connector for everyone in the organization. A connector links Claude to an outside app or service. The option is on the connector's page in the Connectors directory, inside the **Admin** menu if the page has one. The Owner's own account is a separate step, done afterward with **Connect to Claude** or **Add**, whichever the page shows.